**Projects as a personalization tool in Claude**

Projects in Claude offer a means of personalization. A project can include custom instructions for Claude as well as custom context. Anthropic recommends projects as one strategy for adapting when an older model is deprecated, because the instructions and context they hold can help a new model understand a user's needs and preferences and adapt to them. Projects sit alongside memory and past-chat search among the personalization options for model transitions.